**Q: For environment work on Claude Platform on AWS, can I assume GET means `GetEnvironment` and POST means `UpdateEnvironment`?**

That assumption fails twice. The work routes of a Claude Managed Agents environment are divided between `GetEnvironment` and `ProcessEnvironmentWork`, and `UpdateEnvironment` covers none of them.

```text
GetEnvironment
  GET  /v1/environments/{id}/work
  GET  /v1/environments/{id}/work/{work_id}
  GET  /v1/environments/{id}/work/stats

ProcessEnvironmentWork
  GET  /v1/environments/{id}/work/poll
  POST /v1/environments/{id}/work/{work_id}
  POST /v1/environments/{id}/work/{work_id}/ack
  POST /v1/environments/{id}/work/{work_id}/heartbeat
  POST /v1/environments/{id}/work/{work_id}/stop
```

First, every `POST` to a work route needs `ProcessEnvironmentWork`. Second, the poll route needs that IAM action too, although its method is `GET`. The `AnthropicSelfHostedEnvironmentAccess` managed policy grants both actions, among others.